**Workload Identity Federation, sign-in, or Developer API key for a resumed conversation**

Workload Identity Federation settings are the credential to use when a workload, such as a CI job or a server, continues another organization's conversation in Claude Code or the Claude Agent SDK. The settings must be those of the organization the conversation came from. On your own machine, signing in to that organization does the job. A Developer API key from that organization covers the case where neither sign-in nor federation settings exist for it. Without any access to the organization, the remaining option is a new conversation.